Creating a bundle, renaming one, or working with its credentials and domains from the command line needs `ant` 2.24.0 (2026-12-22), the release that brought those operations to Anthropic's CLI. Read-only repositories came earlier, in 2.20.0 on 2026-12-14, and the endpoints for repositories and plugins came before that, in 2.18.0 on 2026-12-09. All of these additions belong to one feature, Claude Tag Bundles, whose support was spread across those three releases.